**Q: Where does a new beta helper go in the Anthropic TypeScript SDK, and can I give it its own folder?**

Beta helpers in the anthropic-sdk-typescript repository live in `src/helpers/beta/` and carry the prefix `beta`, as `betaZodTool` and `betaTool` do. Helpers that are generally available (GA) stay in `src/helpers/`.

A folder won't work for the subpath. A `helpers/beta/<name>` subpath has to be a flat file at `src/helpers/beta/<name>.ts`, because the wildcard export doesn't resolve a directory. Both `src/helpers/` and `src/helpers/beta/` are places for hand-written features, and the generator never touches `src/helpers/`.